Multi-language support is among the capabilities that Anthropic's case study credits to cubic, a code review platform that chose Claude Sonnet 4. According to the case study, Claude delivers consistent code review quality across programming languages in cubic. The range it names runs from TypeScript and Python to less common languages like Elixir.